A developer looking for the model default, the ports, the bash command allowlists or the blocked patterns in riv2025-long-horizon-coding-agent-demo, an archived Anthropic repository, finds them in `src/config.py`. Enforcement sits in `src/security.py`, a file to understand before changing anything else. The session loop, state machine and message construction fill roughly 2000 lines of `claude_code.py`, and orchestration belongs to `bedrock_entrypoint.py`. These four files, taken in the reverse of the order given here, head the reading list in the repository's onboarding guide, `ONBOARDING.md`.